Taking a Claude-built knowledge graph from demo to production depends on knowing whether a prompt edit helped. The method is a repeated cycle: revise the prompt used for extraction, score the output against the hand-labeled gold set again, and compare the new F1 with the old one. F1 summarizes precision and recall in a single number. The tooling for this cycle is the evaluation harness in the `evaluation/` directory of the Claude Cookbook guide "Knowledge graph construction with Claude".